Routines tied to a self-hosted environment used to be left on after that environment was removed, so their runs failed. Claude Code 2.1.299, released October 14, 2026, changed this for cloud sessions: the routines are switched off immediately, and every one displays why, at the moment the self-hosted environment is deleted.